**I spotted `allowedEgressHosts` and `otlpEndpoint` in the Claude Desktop configuration reference. Can I add those to our Claude Enterprise HIPAA policy for Cowork?**

Those two keys apply only to third-party deployments of Claude Desktop. The configuration reference describes third-party deployments, so a key appearing there doesn't mean it works for your setup, and `allowedEgressHosts` and `otlpEndpoint` are examples of keys limited in that way. The HIPAA configuration itself doesn't apply to Claude Desktop on third-party platforms.

For Cowork (local mode) under the HIPAA configuration, Anthropic's sample Claude Desktop policy, which a device management tool installs on macOS and Windows computers, uses four other keys: `forceLoginOrgUUID`, `isLocalDevMcpEnabled`, `isDesktopExtensionEnabled` and `otlpContentCapture`.